**How much model choice do I give up for async compaction if I use Google-managed Claude, or Foundry hosted on Anthropic, instead of the Claude API?**

One model: Claude Mythos Preview. Claude Models on Google Cloud (Google managed) and Microsoft Foundry (hosted on Anthropic) share a single 17-model list for background compaction, the beta that summarizes earlier messages while the conversation goes on:

- Claude Fable 5.2, 5.1, 5
- Claude Mythos 5.2, 5.1, 5
- Claude Opus 5.6, 5.5, 5, 4.8, 4.7, 4.6
- Claude Sonnet 5.6, 5.5, 5, 4.6
- Claude Haiku 5.5

On both platforms it runs through the Messages API and needs the `compact-2026-09-04` beta. This list doesn't apply to Microsoft Foundry hosted on Azure, which supports fewer models.